**Design note: seat types for provisioned users on a Claude Team plan**

**Background.** The Claude Team plan has two seat types. Standard covers base features, usage limits and Claude Code access. Premium covers all of that with higher usage limits. Our organization owns both types and adds users through provisioning, for which JIT and SCIM follow the same seat rule.

**Default behavior.** A user provisioned via JIT or SCIM is automatically assigned the highest-available seat type at the moment they are added. An open Premium seat can therefore go to a newcomer who needs only Standard, for example a developer who wants Claude Code, which Standard already includes.

**Option A: correct by hand.** Admins and above can reassign seat types after provisioning in Organization settings > Members.

**Option B: group mappings.** Enabling group mappings with JIT or SCIM provisions users directly to a specific seat type.

**Decision.** We enable group mappings and keep manual reassignment for exceptions.

**Procedure for exceptions.** Suppose a provisioned newcomer holds the last Premium seat and a Standard member needs it. No extra seat has to be bought if the Admin works in this order:

1. Set the newcomer's tier to "No seat assigned," which frees the Premium seat.
2. Set the Standard member's tier to "Premium."
3. Set the newcomer's tier to "Standard."

The "No seat assigned" state keeps a person in the organization without access to Claude until a seat is assigned again, so all three steps should be finished in one sitting.